# Checklist: pointing existing tlog-tiles tooling at Anthropic's log

Teams that already own a client for C2SP tlog-tiles, the open specification for serving a log as signed checkpoints plus static tiles, can reuse it with the Access Transparency transparency log. The log is in beta and lives under the Compliance API. Confirm these items first.

- [ ] **Credentials reach every route.** The whole surface requires the Activity Feed's scope. The reason is the entry bundles, which contain event plaintext: the canonical bytes of each Access Transparency event.
- [ ] **Hash tiles resolve.** The route is `GET /v1/compliance/transparency_log/tile/{level}/{index}`. Clients compute proofs themselves from these tiles. The client should expect `application/octet-stream` holding concatenated 32-byte SHA-256 hashes.
- [ ] **Entry bundles resolve.** The route is `GET /v1/compliance/transparency_log/tile/entries/{index}`, also `application/octet-stream`. Leaf entries (one for each logged event) follow one another, and a big-endian `uint16` length precedes each.
- [ ] **Path building is left unchanged.** Addressing follows tlog-tiles exactly, including the `{level}` and `{index}` grammar, the `x001/234` index form for large trees, and `.p/{width}` for a partial tile, meaning one that has not filled.
- [ ] **A `400` is treated as a path bug.** It signals a malformed `level`, `index`, or partial-tile width.
- [ ] **One fetch routine serves both routes.** Entry bundles are identical to hash tiles in addressing, partial form, caching, and errors. Only the parsing of the body differs.
- [ ] **The log exists.** It is created when the first Access Transparency event is recorded for the organization after enablement. Until then each transparency log endpoint returns `404`.

Pin the tooling to behavior you have tested, because endpoints and response shapes can change during the beta.